**After Anthropic flags abuse or asks about misuse**

Once Anthropic identifies abuse, a Cyber Verification Program customer has 48 hours to investigate and must then work with Anthropic on remediation. A misuse inquiry from Anthropic carries a longer clock: the response is due within seven days. Separately, Anthropic may request proof that the customer is meeting the program's security requirements. The first set of duties is called Cooperation and the evidence request falls under Ongoing Review; organizations at any access level and individuals are all subject to them.